**Letting Claude know that nothing was paid (Python)**

After your code blocks a refund that lacks approval, Claude has to learn what happened. With async tools on Claude Platform, where Claude can request a step before its approval arrives, the function behind the tool reports the refusal in two fields: an explanation in `content` and a `status` of `"failed"`. The loop carries the pair into the call's `tool_result` block.

```python
approved_refunds: set[str] = set()  # filled by your approval system

def issue_refund(refund_id: str) -> dict[str, str]:
    if refund_id not in approved_refunds:
        return {
            "status": "failed",
            "content": f"Refund {refund_id} has no approval on record. Nothing was paid.",
        }
    # Payment code goes here.
    return {"status": "completed", "content": f"Refund {refund_id} is paid."}

outcome = issue_refund("refund_2abc3def")
print(f"{outcome['status']}: {outcome['content']}")
```